To save round trips, a translation marketplace collects its agent's quote requests until five have arrived, then answers them together in arrival order. Sometimes three arrive and the fourth never does.

The batching is the likely cause. The agent runs in a Claude Managed Agents session created with async tools (`async_tools={"type": "enabled"}`), which let it keep working while calls are open. In such a session the server can hold back a call until the client answers others, so a client that waits for more calls may be waiting on something its own silence blocks.

Neither the batch nor the ordering is needed. A client can answer while the session is still `running`, and in any order. Each quote goes back once it's ready:

```python
client.beta.sessions.events.send(session.id, events=[{
    "type": "user.custom_tool_result",
    "custom_tool_use_id": call.id,
    "content": [{"type": "text", "text": text}],
    "is_error": False,
}])
```